`cache_write` is the legacy cache write key in a Claude apps gateway `pricing.overrides` row, the `gateway.yaml` entry that sets contracted rates for the spend meter. A row normally needs all five rates: `input`, `output`, `cache_read`, `cache_write_5m`, and `cache_write_1h`. The one exception is `cache_write`, which fills in whichever cache write rate the row doesn't set. Before Claude Code v2.1.334, use `cache_write` in place of `cache_write_5m` and `cache_write_1h`.